Before work can be divided among parallel subagents, someone has to find out what the pieces are. In Anthropic's Python orchestration mode example, a session-level multiagent mode built on the Claude API with `claude-opus-5-6`, the suggested order is for the main agent to investigate by itself first. After that scouting has produced the list of work items, the agent launches subagents across the list. The description of the example's custom `Workflow` tool, which runs the subagents, names this scout-then-fan-out order "hybrid" and presents it as a useful default.